**Sprouts Data Intelligence: B2B prospect search in the Claude marketplace**

Sprouts Data Intelligence is a listing in the Claude marketplace on claude.com, found at https://claude.com/marketplace/plugins/sprouts. It gives access to the B2B prospect database run by Sprouts.ai. B2B stands for business-to-business, and a prospect is a person or company that a seller might approach as a potential customer. The listing's tagline is "From query to qualified lead in seconds." An "Add to Claude" link appears on the page and opens in a new tab.

Access to the database works through natural language queries, meaning that a user states a request in ordinary words. Two kinds of record can be searched for: contacts and companies. According to the listing, a search can use job title, industry, location and company size. That list of criteria ends with "and more," so those four are the ones named rather than the full set.

Seven tools appear under the listing's Tools heading, in this order:

1. `sprouts_data_intelligence`
2. `move_to_sprouts`
3. `query_templates`
4. `query_refinement`
5. `search_history`
6. `icp_analysis`
7. `sprouts_user_preferences`

The first tool's name matches the name of the listing itself. Three of the seven include the word "sprouts" (`sprouts_data_intelligence`, `move_to_sprouts` and `sprouts_user_preferences`), and two begin with "query" (`query_templates` and `query_refinement`). The remaining two are `search_history` and `icp_analysis`.